In the middle of a long conversation about a grant budget, a nonprofit's finance officer wants to switch models and can't find the control where she remembers it. Her organization runs Claude Desktop through a third-party provider, and the app updated recently.

She should look just below where she types. For third-party deployments, Claude Desktop v18.35363.2 (2026-12-04) changed the message box in Chat and Cowork: in an open chat or task, the model picker moved to a row under the box. When she works in a Cowork task, that row also holds the folder picker and the permission picker. She can choose the model, the folder and the permissions for an open Cowork task from the same row.